Keeping a general ledger in sync without exporting data or switching tools is one of the claims made for a plugin in the Claude marketplace. Its listing also says that a user can create journal entries, generate reports, classify activity, review balances, query transactions and browse accounts, all from a single conversation with Claude. These capabilities are how the marketplace page describes Entendre, which connects Claude to Entendre's Unified API.